**Rendering video with the Zoom Video SDK: Windows, macOS and Linux compared**

The Zoom plugin, a partner-built Claude plugin in Anthropic's knowledge-work-plugins repository, includes a guide to the Linux Video SDK. It opens with a point marked critical: the Linux SDK, unlike the Windows and macOS versions, has no Canvas API.

The guide contrasts two ways of getting video onto the screen. With the Canvas API, the SDK does the drawing itself into a native target. With the Raw Data Pipe, the SDK hands frames to the application, and the application draws them.

| Platform | Canvas API | Raw Data Pipe |
|---|---|---|
| Windows | Yes, the SDK renders to an HWND | Yes, YUV420 frames |
| macOS | Yes, the SDK renders to an NSView | Yes, YUV420 frames |
| Linux | No | The only option, YUV420 frames |

A Windows or macOS developer can therefore choose between built-in rendering and raw frames. A Linux developer has no such choice and must use the Raw Data Pipe and write the rendering code.

What travels through the pipe is raw data, meaning media that is neither compressed nor processed. Video comes as YUV420, also called I420, split into separate Y, U and V planes. Share data uses that same YUV420 layout, and audio comes as raw PCM 16-bit samples.

One more step separates these frames from the display. Most UI frameworks expect RGB or RGBA pixels rather than YUV, so the guide treats conversion from YUV to RGB as a requirement for rendering. On Linux that conversion is part of the application's own code.